**Q: I loaded the Zoom Video SDK with a script tag, no bundler. I'm guessing the global isn't called `ZoomVideo` the way the npm import is. Is that correct?**

Correct. The `build-zoom-video-sdk-app` skill in the Zoom plugin of Anthropic's knowledge-work-plugins repository notes that the CDN build of the Zoom Video SDK exports a global named `WebVideoSDK`, not `ZoomVideo`. Your code must also read its `.default` property:

```javascript
const ZoomVideo = WebVideoSDK.default;
const client = ZoomVideo.createClient();
```

Assigning `WebVideoSDK.default` to a constant called `ZoomVideo` lets the rest of the code match the npm version, including `client.init('en-US', 'Global', { patchJsMedia: true })` and `client.join(topic, signature, userName, password)`.